A garden planning app labels plant photos with Claude Haiku 4.5 and drafts planting schedules with Claude Sonnet 4.5, and its developer is considering Claude Sonnet 4.6 for the schedules. Before testing, he wants Anthropic's thorough description of all three and wonders whether the two 4.5 models are bundled in one document.

They are not bundled. Each of these models has its own system card, which is Anthropic's detailed documentation of a Claude model. For the photo labeling model, the Claude Haiku 4.5 System Card is at https://www.anthropic.com/claude-haiku-4-5-system-card. For the current schedule writer, the Claude Sonnet 4.5 System Card is at https://www.anthropic.com/claude-sonnet-4-5-system-card. For the candidate, the Claude Sonnet 4.6 System Card is at https://www.anthropic.com/claude-sonnet-4-6-system-card. His reading list has three documents.